**How can I stop background work in a Python async tool loop for Claude?**

*My loop calls the Messages API and runs a slow tool on a thread pool. If the loop has to quit early, how does the worker find out?*

One way is a shared `threading.Event` that the work watches. Anthropic's async tool loop tutorial does this in `run_tests`, a stand-in for a real test run:

```python
import threading

stop = threading.Event()

def run_tests(package: str) -> str:
    if stop.wait(timeout=10):
        raise RuntimeError("The test run was stopped.")
    return f"{package}: 227 passed, 1 failed (test_login)"
```

The call to `stop.wait(timeout=10)` serves as the simulated 10 seconds of work. If the event is set, the function raises the `RuntimeError`. Otherwise the timeout passes and it returns a fixed summary.